# Retrospective: a router that moved easy turns off Claude Mythos 5.2

**Scenario.** A research agent on the Claude API runs its main loop on Claude Mythos 5.2 with thinking enabled and prompt caching on. To cut cost, a router sends simple turns, with the whole transcript, to a model released earlier.

**What went wrong.** Prompt caches are model-scoped, so a routed turn could not read the cache that Claude Mythos 5.2 had written. Switching models has no cache-preserving form. The transcript also held Claude Mythos 5.2 thinking blocks. No earlier-released model can read those blocks, or those of Claude Fable 5.2, so the API dropped them on each routed request.

**Change 1: one model in the main loop.** The loop stays on Claude Mythos 5.2, and cheaper sub-tasks go to a spawned subagent.

**Change 2: adjust effort from inside the conversation.** For turns that need a different `effort`, the agent appends a system message with empty content, where `...` stands for the chosen level:

```
{"role": "system", "content": [], "output_config": {"effort": ...}}
```

This preserves the cache and requires the beta header `mid-conversation-output-config-2026-07-01`. Besides Claude Mythos 5.2, it is available on Fable 5.2, Fable 5.1, Mythos 5.1, Opus 5.6, Opus 5.5, Opus 5, Sonnet 5.6, Sonnet 5.5 and Haiku 5.5 (thinking on only).

**Change 3: pin the top-level setting.** The team wanted `output_config.effort` written out in the request and worried that adding it would invalidate the cache. They set it to the model's default. An explicit default is equivalent to omitting the field, so pinning it costs nothing in cache invalidation.